Guidance on how to structure the final report is in `assets/report-template.md`, and the quality checks for it are in `assets/quality-checklist.md`; both support report assembly, which is Task 5. A deeper treatment of discounted cash flow (DCF) and comparable-company (comps) analysis is in `references/valuation-methodologies.md`, which supports valuation, Task 3. All three are supplementary files of initiating-coverage, the equity research initiation skill in Anthropic's financial-services GitHub repository.